**Q: We're on Claude Managed Agents, not raw Messages API calls. I figure changing the agent's model to Claude Fable 5.2 is the only edit. Our agent does have an advisor, if that matters.**

It matters: the advisor is a second model name to update. An advisor attached to a Claude Managed Agents agent follows the same model requirements as the advisor tool, where the advisor must be at least as capable as the model it advises and a Claude Fable 5.2 executor accepts only Claude Fable 5.2 or Claude Mythos 5.2. So when you move the agent's model to Claude Fable 5.2, set the advisor's `model` to `claude-fable-5-2` or `claude-mythos-5-2` in the same update. An advisor left on Claude Fable 5.1 or Claude Mythos 5.1 doesn't meet the requirement.